**Coding organization-days and the 80% cache-read mark**

Coding organization-days, each one organization's day of tool-using, cache-enabled traffic labeled as coding, mostly drew their input from the prompt cache in Anthropic's August 2026 aggregate of Claude API usage: about 72% of them read 80% or more of input tokens from it. A separate six-hour sample looked at individual coding requests with 25 or more prior tool calls and found 92% read, 7% written and under 1% uncached.